**A service account that can't read flagged messages**

Consider a service account on Claude Platform that calls the Safety Cases API to read a flagged message. The account needs the admin role, and the same is true when a user makes the call. Its access token for flagged messages must carry the `flagged_messages:read` scope. Other credentials stored in `ANTHROPIC_AUTH_TOKEN` or `ANTHROPIC_API_KEY` should be unset. Where the organization uses an IP allowlist, the call has to leave from a listed address. These are the items to verify when the read returns a 403 error.